Re-grading in place, in `/claude-api hillclimb`, replaces the scores of every variant of a Claude-powered app after the eval's grader has been fixed. A comparison comes before the overwrite: how many cases moved between old and new grades, and whether the variant ranking changed. The loop carries on if the previous best variant is still best and its lead over the baseline held. A flipped ranking, or a lead that collapsed to noise, means earlier rounds were tuned to the wrong signal. The response then is a before/after table and a proposal to restart from baseline.